Users of Hebbia's document analysis platform do not have to master prompt engineering, because the platform produces the prompts for them. The Claude customer case study of the company credits this to automatic prompt generation. Hebbia has acknowledged where the idea for its prompt generator came from, saying that the Anthropic prompt generator largely inspired it.